A wedding videographer keeps finished clips in a MegaScenes library and has one short video that looks too small for the screen a client plans to use. She would like a larger version without exporting the file, running it through a separate program and uploading it again.

HD Video Upscaler, a plugin listed in the Claude marketplace at claude.com/marketplace/plugins/hd-video-upscaler, fits this case. Upscaling means producing a higher-resolution version of existing footage. The plugin takes a video from the user's MegaScenes library as its input, upscales it, and saves the result back to that same library. The videographer's clip therefore starts and ends in MegaScenes, and the upscaled version is in her library when the job is finished.